Tom owns a bike shop that supplies fleets to local businesses. If he tells his assistant to file a customer email on a sale, he wants to know whether he will be asked to confirm the same thing again.

The crm-autopilot skill in Anthropic's small-business plugin addresses this in its log-email example, at step 5, the approval gate, where the question of the user's sign-off comes up. There the activity write happens inline, with no separate gate, because the user explicitly asked for it by saying "Add this thread to the deal."

A second condition also applies. The contact in the sample data, Sarah Lin, already existed in HubSpot, so no contact-creation announcement was needed. Tom's case matches the example when both hold: he asked for the log himself, and the customer is already a contact.